**Reading an agent's skills with the Anthropic Terraform provider**

Two nested attributes describe a skill entry when agents are read through the Anthropic Terraform provider, which is beta pre-release software. One is named `anthropic` and the other `custom`, and Terraform can read them but not set them here. They appear in every entry of an agent's skills list, which the `anthropic_beta_agents` data source exposes as `items.skills`. The full paths are:

```text
items.skills.anthropic
items.skills.custom
```